Canopy is the demo app that the agent in Anthropic's archived riv2025-long-horizon-coding-agent-demo builds. It exposes a REST API through API Gateway and Lambda. The expected endpoints come from `BUILD_PLAN.md`, the app's specification, and cover projects, issues, sprints and comments. They include these:

```
POST /projects
POST /projects/{id}/issues
PATCH /sprints/{id}
POST /issues/{id}/comments
```

All request and response types are defined as Zod schemas in the generated `shared/` package.